**How to find a setting in the agent toolset returned by `anthropic_beta_agent`**

The `anthropic_beta_agent` data source of the Anthropic Terraform provider retrieves a Claude Managed Agents agent; its one required argument is `agent_id`. The provider is in public beta, so breaking changes may occur. The read-only `tools` list includes `agent_toolset_20260401`, and the steps below locate several settings inside it.

1. **Start with the default block.** `tools.agent_toolset_20260401.default_config` has two attributes. One is the Boolean `enabled`, and the other is `permission_policy`, the permission policy for tool execution.

2. **Move into `configs` for the write tool.** At `tools.agent_toolset_20260401.configs.write` the attributes are again a pair: `enabled`, a Boolean, and `permission_policy`.

3. **Expect three names inside either policy.** Both of these `permission_policy` blocks nest the options `always_allow`, `always_ask` and `auto`. The policy under `configs.web_search` uses those three too.

4. **Check the URL sources of web fetch.** Under `configs.web_fetch.url_sources`, the available options depend on the block. `user_input` is limited to `all` and `none`, whereas `client_tool_results` and `server_tool_results` offer `only` and `except` in addition.

The paths covered, with their children:

```
tools.agent_toolset_20260401
  default_config
    enabled
    permission_policy: always_allow, always_ask, auto
  configs.write
    enabled
    permission_policy: always_allow, always_ask, auto
  configs.web_fetch.url_sources
    user_input: all, none
    client_tool_results: all, except, none, only
    server_tool_results: all, except, none, only
```

A path such as `user_input.only` does not exist in this schema, and neither `write` nor `default_config` has attributes beyond the two shown.